**My code reviewer is one call to Claude Opus 4.8, with no post-processing. I wrote "only flag important issues." Is there a better way to have it filter its own output?**

Replace the qualitative word with a concrete reporting threshold. For single-pass self-filtering, where Claude Opus 4.8 both finds issues and decides which to report, a term like "important" leaves the cutoff undefined. Spell out what qualifies and what may be skipped, for example:

```text
report any bugs that could cause incorrect behavior, a test failure, or a misleading result; only omit nits like pure style or naming preferences.
```

This version names three consequences that make a bug reportable and limits omissions to minor matters such as style and naming. The exact bar matters because Claude Opus 4.8 might withhold findings that it determines fall beneath the one you state.